A regional utility's support widget stopped loading one morning, and the operations lead who owned it was baffled: nobody had deployed anything in months. She wanted to know how untouched code could break.

One possible cause appears in the versioning and compatibility reference of the Contact Center skill in the partner-built Zoom plugin, which lives in Anthropic's knowledge-work-plugins GitHub repository. According to that reference, Zoom enforces minimum versions of its SDKs (software development kits) every quarter. An SDK that falls below the minimum can stop functioning in production even though the application's own code has not changed.

The reference also notes that Zoom announces these enforcement windows with advance notice. For the operations lead, the first check is which SDK version the widget ships, compared against the minimum Zoom has announced.